**Choosing between attendance and registration reports for a Zoom event**

Which Zoom Events API report to call depends on what is being counted. Registrations for the event come from `GET /zoom_events/events/{eventId}/reports/ticket_registration`. Attendance for the event, described as Live or Lobby, comes from `GET /zoom_events/events/{eventId}/reports/event_attendance`. Attendance narrowed to a single session comes from `GET /zoom_events/events/{eventId}/reports/sessions/{sessionId}/attendance`. In the Events endpoint inventory of the Zoom plugin for Claude, their operation IDs are `EventRegistrationsReport`, `EventAttendanceReport` and `SessionAttendanceReport`.